How Box was reimagining its roadmap around enterprise AI agents was one subject of a technical deep dive that Box presented with Anthropic. The same session invited viewers to "Learn about the latest innovations with Sonnet 3.7 in action," naming the Anthropic model that it showed. Both subjects belong to the on-demand webinar whose full title is "AI agents in the Enterprise: Leadership lessons and demos from Box and Anthropic."